**Domain lists are too coarse for what I'm building. Can I route srt's traffic through a proxy of my own?**

The Anthropic Sandbox Runtime (srt) README describes an advanced option called "Bring Your Own Proxy", in which your proxy replaces the built-in ones. It lists three uses: inspecting and modifying traffic with tools like mitmproxy, custom filtering logic beyond simple domain allowlists, and audit logging of all network requests. Its example starts mitmproxy with a custom filtering script:

```bash
# Start mitmproxy with custom filtering script
mitmproxy -s custom_filter.py --listen-port 8888
```

There is a caveat. The README notes that custom proxy configuration is not yet supported in the new configuration format, and that the feature will be added in a future release.